In a Docker Compose stack, `CMA_SANDBOX_WORKSPACE_KEEP` sets the limit for idle cleanup, which deletes idle sessions' `/workspace` files in self-hosted Claude Managed Agents. For a rollback, record its value from the new `.env`, then put this line in both the old and the new `.env`:

```bash
CMA_SANDBOX_WORKSPACE_KEEP=0
```

A release without idle cleanup tolerates the line safely. If the line is absent, add it, because the limit defaults to 7 days. A value in the terminal overrides the file, so clear it before redeploying:

```bash
unset CMA_SANDBOX_WORKSPACE_KEEP
```